# Decision guide: choosing an inference provider for self-hosted Claude Managed Agents

A self-hosted Claude Managed Agents server can send its model calls to the Claude API, to a cloud provider, or to your own model gateway. This choice of inference provider is optional and exists only on self-hosted servers. Three questions show what the choice affects.

**Do your user messages send images or documents by URL?**
- Calling the Claude API with no model gateway: a `url` source loads.
- Any other arrangement, such as a cloud provider or a gateway: the model gets only the URL. Switch to a `base64` source, or to a `text` source for documents.

**Do your agents use async tools?**
- With a model gateway, or with Amazon Bedrock in AWS GovCloud: create sessions without async tools.
- Where you do use them on your server: the agent makes each async tool call itself instead of writing a script.

**Do you put budgets on sessions?**
- Session budgets are counted with your server's prices. Those default to Anthropic's list prices as of the release that you run.
- To use a budget with your own model ID, set your own prices.
- To have a budget count running time, also set your own prices.

As an illustration, take a team that routes calls through its own gateway, uses its own model ID, and wants budgets. It sends images as `base64`, creates its sessions without async tools, and sets prices on the server. A team that calls the Claude API directly can keep `url` sources in user messages.